**Q: A teammate set our Claude Sonnet 5.5 coding agent to `medium`, saying that's the standard effort anyway. Is he right, and does it matter?**

He's mistaken about the default: Claude Sonnet 5.5 defaults to `high` effort, so `medium` is a step down. The step was large on Anthropic's internal 370-task agentic-coding benchmark. Run on September 24, 2026, with one attempt per task and no advisor model, Claude Sonnet 5.5 at `medium` scored 62.7% for $0.16 USD per attempt. At `high` it scored 77.8% for $0.33. So `medium` came in about 15 points lower for about 48% of the cost per attempt. The 128,000-token output cap cut off none of its attempts at either level.